**I've used TripIt for years. Am I right that Tineo is pitched at people like me?**

Yes. In its Claude marketplace listing, Tineo presents itself as a TripIt alternative, asking, "Looking for a TripIt alternative?" Tineo's own description is that it combines travel organization with three further things: conversational planning, travel search and collaboration. Conversational planning means telling Claude or the Tineo assistant what you want to add or change. Travel search covers flights, hotels, Airbnb stays, restaurants and things to do. Collaboration refers to planning with other travelers through shared itineraries, polls and checklists. The comparison with TripIt is Tineo's own positioning of its product.